**What a sign-in connection is in Sign in with Claude**

Sign in with Claude lets people sign in to an app with their Claude account. It is a Beta Service, meaning prerelease software whose endpoints, parameters and behavior can change during the beta, and it might not be suitable for production use.

Some apps need access that outlasts a single sign-in. The record of such a lasting link between an app and a user's Claude account is called a sign-in connection. While it exists, the app can obtain new ID tokens without asking the user to sign in again. Both parties can end it: the app or the user does so by unlinking the app.

Connections do not appear on every sign-in. Anthropic makes one when the user signs in and approves offline access, the permission that lets an app keep its access. The tokens issued at that sign-in belong to the connection, and so do the tokens from each refresh that follows. If the user signs in without offline access, no connection is made.

For sign-ins that request only sign-in scopes, the owner of the connection is the individual user rather than an organization. There is also a limit of one: a given user has at most one sign-in connection with a given app.

The concept becomes practical in four situations. An app meets it when it stores refresh tokens for its users, when a user asks whether the app is linked to their account, when one user's access must be ended (after a token leak, for example), and when a refresh that used to succeed returns an error. An app that needs a user's details only at sign-in is dealing with the ordinary sign-in flow instead, and an organization that linked the app for billing is managed as a linked customer.